A bioinformatics developer does her work in Claude Code and wants it to standardize the raw instrument exports that scientists send her. She has a downloaded ZIP file and needs to know where on her machine its contents belong.

The ZIP holds the Instrument Data to Allotrope skill, which converts instrument files into Allotrope Simple Model (ASM) JSON or flattened 2D CSVs. To install it for Claude Code, she unzips it on her own computer into a new folder named `instrument-data-to-allotrope` inside `~/.claude/skills/`. The skill's `SKILL.md` file must end up at this path:

```
~/.claude/skills/instrument-data-to-allotrope/SKILL.md
```

With the file in place, she starts Claude Code and runs `/skills` to check that instrument-data-to-allotrope is listed.